**Using a Claude subscription in a GitHub workflow**

You may have copied a Claude Code GitHub Action workflow that expects an API key while you intend to authenticate with your Claude subscription (Pro, Max, Ultra, Team, or Enterprise). One line in the workflow needs to change. Find this line:

```yaml
anthropic_api_key: ${{ secrets.ANTHROPIC_API_KEY }}
```

Swap it out so the step passes your subscription's OAuth token secret:

```yaml
- uses: anthropics/claude-code-action@v1
  with:
    claude_code_oauth_token: ${{ secrets.CLAUDE_CODE_OAUTH_TOKEN }}
```

The input that carries subscription authentication is `claude_code_oauth_token`.